**More reminders, less compliance?**

*Our agent loop on Claude Sonnet 5.5 appends "remember to keep changes minimal" after every single tool result. I figured repetition would make it stick, but the model seems to skip right past it. Should I word it more strongly?*

Look at the frequency. Claude Sonnet 5.5 can ignore your own instructions and reminders when they come after every tool result, so a harness on the Claude API should not send one after each result with that model. Remove the automatic per-result reminder.

When you do send a notice, put it in a separate mid-conversation system message after the `user` message that holds the tool results, and don't combine it in a block with anything the user said. The user's words belong in a `text` block after the last `tool_result`.